A laptop went missing at a wedding-planning startup, and it held the secret that links the vendor-lookup agent to the company's internal tools. The lead developer needs a replacement, and would like to know who has looked at the value.

That secret is the tunnel token of an MCP tunnel, a Claude Platform research preview that reaches MCP servers in a private network. It is handled in the **Connection** section of the tunnel's detail page in the Claude Console. **Rotate token**, which needs the admin role, invalidates the current token and issues a new one. The eye icon (**Show token**) fetches the token, and the copy icon copies it for the secret store of the tunnel stack running in the network.

Each reveal and each rotation is recorded in the organization's Compliance API activity log. Rotating does not sever cloudflared connections that are already established.